**Untrusted input: one risk, three controls**

Untrusted input can steer an agent in Claude Managed Agents (beta). The standard illustration is a ticket that tells the agent to cancel every open order. Three controls address this risk:

- Give the agent the smallest tool set.
- Keep untrusted input away from powerful tools.
- Require approvals for risky actions.

These controls lower the risk, but they do not remove it.